Q: `BetaMcpToolset` has a builder, fine. Which request method accepts it? I assumed `.addMcpServer(...)`, since both have MCP in the name.

A: It goes to `.addTool(...)`. The MCP connector, which links a Claude request to a Model Context Protocol server, takes two calls on the same request in the Anthropic Java SDK. `.addMcpServer(...)` adds the server, and `.addTool(...)` receives the toolset, built with `mcpServerName(...)`:

```java
.addMcpServer(...)
.addTool(BetaMcpToolset.builder().mcpServerName(...).build())
```

Use the two together. The connector is a beta feature, so `BetaMcpToolset` is imported from `com.anthropic.models.beta.messages`, along with that package's `MessageCreateParams`, and the request is sent through `client.beta().messages()`.